**I passed the string "report.pdf" to `client.files.upload` in Ruby, and what reached Claude clearly wasn't my report. Doesn't the SDK open the file for me?**

It doesn't when you give it a plain `String`. The Anthropic Ruby SDK uploads a `String` as the file's contents, so the Claude Files API received the characters `report.pdf`, not the PDF stored at that path.

To upload from disk, wrap the path in `Pathname(...)`:

```ruby
require "pathname"

file = client.files.upload(
  file: Anthropic::FilePart.new(Pathname("report.pdf"), content_type: "application/pdf")
)
```

Upload the report again this way and use the new `file.id` in your messages. The `client.files` interface is out of beta, takes no beta header, and requires SDK 1.64.0 or later.